**If a script reads plugin data through the Plugins API, will each read show up in the Activity Feed?**

Almost none of them will. The Activity Feed, the Compliance API's event log, can record just one kind of read call from the Admin API's Plugins API: downloading a plugin's files from a member's personal marketplace. That event appears as `claude_plugin_archive_accessed`.

The remaining reads aren't logged there. Listing or retrieving plugins, versions and marketplaces leaves no entry, and neither does listing a plugin's installation settings or shares. If you filter the feed for plugin read activity in a Claude Enterprise organization, `claude_plugin_archive_accessed` is the name to match. The key that reads the feed needs `read:compliance_activities` or `read:org_audit`.